The log of the environment check has finally told a fitness-coaching startup something useful. After a database restore, their Helm upgrade kept failing, and the log contains a line of the form `Secret {namespace}/{name} records key {key}`. One developer proposes inserting the key into the database by hand.

Self-hosted Claude Managed Agents on Kubernetes has its own fix. That message confirms the cause: the environment's key was created after the backup and isn't in the restored database. Delete the Secret that the line names:

```bash
kubectl -n <namespace> delete secret <name>
```

Then run the server's `helm upgrade` once more. It recreates the deleted Secret with a new environment key.

Delete the Secret only when the environment Job's log shows this message. If it shows some other error, leave the Secret in place and fix that error.